A fitness-coaching company has a Python backend and a Go worker, and both read a Claude Managed Agents memory store. After a routine dependency upgrade, an engineer inspecting request logs sees a different beta header on memory store calls, though nobody edited any header code.

The SDKs made the switch themselves. As announced on July 2, 2026, these releases send `agent-memory-2026-07-22` on every memory store call in place of `managed-agents-2026-04-01`: Python 0.116.0, TypeScript 0.110.0, Go 1.56.0, Java 2.48.0, Ruby 1.55.0, PHP 0.36.0, C# 12.35.0, and CLI 1.16.0. For this company, the versions to look for are Python 0.116.0 and Go 1.56.0. The engineer should also search both codebases for memory store calls that pass `betas` explicitly and replace the old value with the new one there, because sending both returns a `400` error.